**Does the format of my commit message really matter in anthropic-sdk-python? I tend to write things like "fix retry bug".**

It matters for releases. In the anthropics/anthropic-sdk-python repository, release-please, the tool that writes `CHANGELOG.md` and `src/anthropic/_version.py` in each release PR, is driven by Conventional Commits with a scope. A subject starts with a type, followed by a scope in parentheses and a colon. The repository's CLAUDE.md gives three examples:

- `feat(tools):`
- `fix(client):`
- `chore(internal):`

A subject like "fix retry bug" has no such prefix. According to the guide, the changelog sections drop untyped subjects, so that commit would be left out of the changelog sections. Prefixing it with a type and scope, in the style of `fix(client):`, follows the convention.